# How to upgrade from Claude Team to self-serve Enterprise

These steps convert an existing Claude Team organization into a self-serve Enterprise organization. The change is not reversible, so decide first that Enterprise is the right fit.

## Steps

1. Open claude.ai/upgrade and click "Get Enterprise plan."
2. At the prompt, pick "Upgrade an existing organization" and select your Team plan organization.
3. Enter enough seats to cover every team member. Enterprise organizations need at least 20.
4. Set a per-user spend limit and a starting usage balance for the whole team.
5. Check the payment details. They are saved from your earlier Team plan payments, and the pencil icon lets you change them.
6. Read the order summary, then click "Confirm upgrade."

## Paying

A credit card is the only payment method supported for the migration itself. Once the organization is on self-serve Enterprise, you can choose a credit card, a debit card or a bank transfer.

On a usage-based Enterprise plan, billing follows actual consumption. Usage credits bought for the Team plan aren't lost: whatever balance remains unused rolls over and becomes available on the new usage-based Enterprise plan.

## Review spend limits afterward

When the migration has finished, go to Organization settings > Usage and look through the per-user spend limits of all members. Clear or adjust any limit that no longer suits your Enterprise configuration.